A back-office manager at a shipping broker has watched her team repeat the same computer routine every morning, and she wonders whether anyone turns that kind of observed work into something an AI agent could run. Tsukumo Labs Inc., a company doing enterprise AI work in Japan, describes its approach in those terms in the summary of its Code with Claude session. It turns opt-in desktop traces into reviewed specs, and those specs run as Claude-powered agents. A desktop trace is a record of activity on a computer, and "opt-in" means that the recording is agreed to first. A spec, short for specification, is the written description of the work. Because the specs are reviewed, the route from her team's routine to an agent would include a check along the way. The order is trace, then reviewed spec, then Claude-powered agent.